**File formats in a Claude legal summarization pipeline**

*I'm new to this. I have PDF text extraction working in Python with `pypdf`, and I send the text to the Claude API. Is ingestion finished?*

Only if PDFs are all you will ever receive. Real-world legal documents might come in a variety of formats, such as PDFs, Word documents and text files. Your data extraction pipeline, the step that turns files into text for Claude to summarize, needs to convert every format you expect to get.

Before deploying, list the file types your users or clients will send and confirm that the pipeline handles each one. If some contracts arrive as Word documents while others are PDFs, the `pypdf` step covers the PDFs, and the Word files need their own conversion path.